To show how a new rule and an existing company policy differ, five items are set side by side for each requirement: what the rule requires, a quoted excerpt of the policy with its name and last-updated date, the gap, the change needed, and the policy owner listed in the policy library index. Claude is told to read the policy and write this block whenever the policy covers the topic explicitly (a direct hit) or covers a related one (an indirect hit). The instruction is Step 3 of the regulatory-legal plugin's `policy-diff` skill in Anthropic's claude-for-legal repository.